**`@Claude !restart`**

`!restart` is a Claude Tag command for a Slack thread:

```
@Claude !restart
```

It archives the thread's session and starts a fresh one that still reads the thread. Starting a new thread and restating the request also works. Restarting abandons whatever the session was midway through, and there's no way to resume it. A silent session may still be working through a long task, so treat `!restart` as a last resort.